The way a tool result or a question from Claude appears in Claude Code is open to customization: these parts of the interface can be edited or replaced. New buttons and inputs can be added too. The mechanism is the mod, a small TypeScript function that hooks into Claude Code's events, and pressing a control added by one mod can prompt a response from other mods. When Anthropic announced the feature in October 2026, the available targets were the terminal, the desktop app, or the two together.